**Q: What filters can I use to build a prospect list with Lusha in Claude?**

For lead generation and prospect lists, the Lusha plugin for Claude filters at two levels. People can be found by title, seniority, department and location. The companies they work at can be narrowed by industry, headcount, revenue, technographics (the technology a company uses), funding and intent. One request can combine the two levels. The sample prompt in Lusha's marketplace listing asks for 20 VP of Engineering contacts at Series B companies in New York, which brings together a job title, a funding stage and a location.